About 20 minutes for a first pass and roughly an hour in total across three versions: those are the build times Blank Metal's Chief Revenue Officer, Elli Rader, gave Anthropic for a tool that handles incoming sales leads. The experience showed her that her ideas did not each require bringing in engineering, and she said of that realization, "That unlocked my creativity." The tool in question is Blank Metal's lead processor plugin, made in Claude Cowork.